Nadia's team writes C# services, and the .NET SDK isn't among the tools pre-installed in Claude Code cloud sessions. She keeps a text note of preparation commands and feeds it to Claude before each task.

A setup script replaces the note. It is a Bash script, attached to a cloud environment, that runs when a new cloud session starts, before Claude Code launches. It exists to install dependencies, configure tools, or fetch anything the session needs that isn't pre-installed, so the toolchain can be in place by the time Claude starts working. Scripts run as root on Ubuntu 24.04, which means `apt install` and most language package managers work. Cloud sessions are offered on Pro, Max, Ultra, and Team plans, and to Enterprise users with a seat that includes Claude Code.